Wen is building a client by hand for a laboratory's instrument server. She planned to announce her protocol version and supported features once, in the first message, and to send bare requests afterwards.

That plan does not fit the Model Context Protocol (MCP) at version `2026-07-28`, which is stateless: servers infer nothing from previous requests. Every request carries a `_meta` object inside `params` with the protocol version and the client's capabilities, meaning the features it supports. Clients should also identify themselves there with a `name` and `version`, unless configured not to.

```json
"params": {
  "_meta": {
    "io.modelcontextprotocol/protocolVersion": "2026-07-28",
    "io.modelcontextprotocol/clientInfo": {
      "name": "example-client",
      "version": "1.0.0"
    },
    "io.modelcontextprotocol/clientCapabilities": {
      "elicitation": {}
    }
  }
}
```

Wen attaches this block to each request she sends, whether it is `server/discover` or `tools/list`, so the server can process that request on its own.